`jwt_lifetime_seconds` is a field of an `oauth2_jwt_bearer` Claude Tag Bundle credential, the type for which Claude Tag gets an access token with a signed JWT. It sets how many seconds each JWT is valid, from 1 to 3,600. In the Claude API's beta Update Bundle Credential endpoint, null resets the value to 300. Changing it requires sending `private_key` as well.

```json
{
  "auth": {
    "type": "oauth2_jwt_bearer",
    "private_key": "<RSA private key in PEM format>",
    "jwt_lifetime_seconds": 600
  }
}
```